Sending betas to the Claude API from PHP might look like a job for a hand-written `anthropic-beta` header, since the Anthropic PHP SDK accepts custom headers through `RequestOptions::with(extraHeaders: ...)`. That header is the wrong route in this SDK. Call a beta method and supply the betas through that method's own `betas` parameter.